**How auto mode in Claude Code came to guard destructive actions**

Claude Code, Anthropic's agentic coding tool for the terminal, has an auto mode in which a classifier reviews actions that the agent wants to take. Versions 2.1.178 and 2.1.183 both tightened what this mode lets through.

The earlier change concerned subagents, the helper agents launched with the Agent tool. Before 2.1.178 there was a gap: a subagent could request a blocked action without review. That release closed it by having the classifier evaluate each subagent spawn before launch. The same version gave permission rules a new form, `Tool(param:value)`, which matches a tool's input parameters and accepts `*` as a wildcard. The changelog's example blocks Opus subagents:

```
Agent(model:opus)
```

Version 2.1.183 turned to commands that destroy work. Four git commands are blocked in auto mode when the user did not ask to discard local work:

```
git reset --hard
git checkout -- .
git clean -fd
git stash drop
```

Amending history has a different condition. Auto mode blocks `git commit --amend` when the commit was not made by the agent in the current session, so the test is who made the commit and when.

Infrastructure teardown has a third condition. The commands `terraform destroy`, `pulumi destroy` and `cdk destroy` are blocked unless the user asked for the specific stack. Each 2.1.183 block is therefore conditional: one depends on a request to discard local work, one on the commit's origin, and one on a request for the stack in question.